**Q: My Claude Code plugin ships a hook script. Where in the hook definition can I put `${CLAUDE_PLUGIN_ROOT}`, and can the script see it too?**

Both routes work for hooks. Claude Code resolves `${...}` path variable references anywhere in a plugin hook's `command` and `args`. The hook process also gets these variables in its environment:

- `CLAUDE_PLUGIN_ROOT`: the absolute path of the plugin's installed version
- `CLAUDE_PLUGIN_DATA`: the plugin's data directory, kept across plugin updates
- `CLAUDE_PROJECT_DIR`: the project root
- `CLAUDE_PLUGIN_OPTION_<KEY>`: one variable per `userConfig` option (a value Claude Code prompts the user for), with the key uppercased

For example, a shell-form hook, whose command is passed to a shell, reads `$CLAUDE_PLUGIN_OPTION_API_TOKEN` to get an option named `api_token`.